**What does the monday.com listing in the Claude marketplace cover?**

The monday.com listing, found at claude.com/marketplace/plugins/monday, offers monday.com project management and CRM (customer relationship management) as something to add to Claude, through an "Add to Claude" link. Its stated scope runs across projects, tasks, portfolios, boards, workflows, milestones, dependencies, forms and dashboards. It also names two higher-level planning items: cross-project portfolio status and critical paths. The scope therefore reaches from the single task up to the status of a whole portfolio of projects.